Marta runs IT for an animation studio whose artists connect from Claude Desktop over SSH to a shared render box. Several artists have added their own scripts that fire around Claude's actions, and Marta wants only the studio's approved ones to run.

Those scripts are Claude Code hooks, and the setting she needs is `allowManagedHooksOnly`. With that key set to `true`, only the hooks that the organization deploys run. In a Claude Desktop SSH session, Claude Code runs on the remote machine and reads that machine's managed settings, so Marta sets the key on the render box rather than on the artists' laptops:

```json
{
  "allowManagedHooksOnly": true
}
```

She then starts a new session. If these are the machine's first managed settings, she also sets `parentSettingsBehavior` to `"merge"`, because limits from Claude Desktop's own policies can otherwise stop applying in Claude Code.